**Q: Am I right that with FastMCP I don't write a separate description for a tool, since the docstring gets used?**

That's correct. In FastMCP, the high-level framework of the official MCP Python SDK, a tool function's docstring automatically becomes the tool's 'description' field. The example docstring in the Python guide of Anthropic's mcp-builder skill describes the operation, lists each validated input parameter with its type under Args, and states the return value, a JSON-formatted string, under Returns. Those last two parts read:

```python
    Args:
        params (ServiceToolInput): Validated input parameters containing:
            - param1 (str): First parameter description
            - param2 (Optional[int]): Optional parameter with default
            - tags (Optional[List[str]]): List of tags

    Returns:
        str: JSON-formatted response containing operation results
```

`ServiceToolInput` is the Pydantic model that validates the example tool's inputs.